Eval auditing works from three materials: the eval's actual code, its config and its data. The README is not the thing to inspect. This rule holds for every check applied to a Claude API evaluation suite, whether the check concerns the cases, the harness that runs them, the cost and latency metrics, the grader or the amount of signal in the results.